**Four questions about sending tool results back to Claude**

These answers cover parallel tool use in the Claude Messages API, where a model such as `claude-opus-5-6` can return several `tool_use` blocks (requests to run your tools) in one assistant turn.

*Two calls finished at different moments. Can each result go in its own message?*

No. Collect the `tool_result` blocks and put them in the one user message that follows the assistant turn:

```json
[
  {"role": "assistant", "content": [tool_use_1, tool_use_2]},
  {"role": "user", "content": [tool_result_1, tool_result_2]}
]
```

The names inside `content` stand in for complete blocks. Each result points to its call through `tool_use_id`, and all results come ahead of any text in that message.

*What goes wrong if the results are split?*

A history with one user message per result "teaches" Claude to avoid parallel calls. Badly formatted results in the conversation history are the most common explanation when parallel calls fail to appear, so inspect the stored messages before anything else.

*One of my tools is slow. Does the rule have an exception?*

Async tools, an optional feature for slow custom tools, narrow the rule. The single-message requirement covers the first `tool_result` block of every call. A call that is still running delivers its subsequent `tool_result` blocks in later messages.

*Must I write the call-and-respond loop myself?*

The SDK offers the tool runner, an abstraction that takes care of the agentic loop, error wrapping and type safety automatically. Running the calls and assembling the user message in your own code remains the alternative, and the formatting rules above describe what that code has to produce.